**Can our multi-cloud wrapper always attach `fallbacks`?**

*I assumed every route to Claude takes the same request body. Our wrapper targets the direct API, batch jobs, Bedrock, Vertex and Foundry, and I planned to add the parameter globally.*

That assumption fails for this parameter. `fallbacks` is the beta Messages API option that re-runs a request on another model after a safety decline, for example on `claude-fable-5-2`. Its availability is limited:

- **Batches API:** rejects the parameter, so batch processing has no server-side refusal fallback.
- **Amazon Bedrock, Vertex AI, Microsoft Foundry:** unavailable.
- **Claude Platform on AWS:** Anthropic's documentation does not list it there.

Make the wrapper conditional. Attach `fallbacks` and its `anthropic-beta` header on direct `https://api.anthropic.com/v1/messages` calls, and omit them on the batch, Bedrock, Vertex AI and Foundry routes.